Felix likes dictating requests to Claude Code, but the key that activates voice input is the space bar, and he presses that key constantly while typing. He would prefer a key that has nothing to do with ordinary text.

Claude Code 2.1.71, released on March 7, 2026, made the activation key rebindable. It added the `voice:pushToTalk` keybinding, which is set in `keybindings.json` and defaults to space. Combinations of a modifier and a letter, such as `meta+k`, have zero typing interference, which makes them a good match for Felix's complaint. He opens `keybindings.json`, binds `voice:pushToTalk` to `meta+k`, and uses that combination to activate voice. If he leaves the keybinding alone, space remains the push-to-talk key.